**Where computer use ranks among Claude Code's tools**

Computer use, which is screen control from the Claude Code CLI on macOS 14 or later, is the broadest and slowest way for Claude to interact with an app or service. Claude therefore tries the most precise tool first. It uses an MCP server if you have one for the service, Bash if the task is a shell command, and Claude in Chrome if the task is browser work and Claude in Chrome is set up. Computer use applies only when none of these fit. Pro, Max, and Ultra plans include it, and it is in public beta for Team and Enterprise.